**Claude in Slack says it can't reach a tool or service**

If Claude replies in a Slack channel that it has no connection for a service, the probable cause is that none was given to that channel, and an admin has to add it. Once that is done, a new thread picks it up on its own, or you can stay in the current thread and name the service in your request. What the admin adds is a Claude Tag connection for that channel.